To let Claude read a Notion workspace through Claude Tag, an admin opens Organization settings, goes to Claude Tag, and then to Claude's connectors. Clicking Add and choosing Notion brings up the connect form. After its fields are filled in, the Connect button saves the Notion connector. If this is the first Notion credential added from that tab, saving turns it on across all workspaces and channels immediately.